**`connector_text` and incomplete blocks in a continued turn**

A `connector_text` block stays in the request only if a tool call or a `fallback` block follows it. Otherwise it is removed before sending. This rule belongs to Resumable Messages, a Claude Platform beta, for the case where a turn without a usable token is continued with a new `user` message. A related rule covers the incomplete block: Claude doesn't see it. To show Claude the incomplete text, copy it into a `text` block at the end of the `assistant` message.